**Is the Compliance API Activity Feed only for chat events? That's what a coworker told me. Also, two of my entries share a timestamp, so which one comes first?**

Chats are just one part of it. The Activity Feed records activity across your whole organization in six areas: authentication, chats, files, projects, administration, and the platform. You read it at `GET /v1/compliance/activities`.

Results arrive in reverse chronological order, so the most recent activity is at the top. Each entry has a `created_at` timestamp that says when the activity occurred. When two entries have the same `created_at`, the feed breaks the tie by activity ID, the value in each entry's `id` field.